An organization looking for Claude Code on web and mobile, Claude Cowork, Code Review, or Claude Design, Slides, and Docs will find all four items on either of two plans. Anthropic's product page for Claude Code, its coding product, groups them under the heading "Available on Team and Enterprise". The listing comes with the conditions that usage limits apply and that prices and plans are subject to change at Anthropic's discretion.